Sam ships vintage records from his garage and has run low on labels again. He would rather say what he needs in one sentence than hunt down the product and check out by hand.

With Shop Pay, Shopify's wallet, connected to Claude Duet (a research preview for Pro and Max plans in the US), the purchase takes four steps:

1. Sam asks Claude Duet, for example, "Order more shipping labels, same as last time."
2. Claude Duet finds the item and asks him to approve the purchase.
3. He clicks "Review in Shop Pay" and approves it.
4. Claude Duet pays with Shop Pay, using a one-time card scoped to the approved amount.

Some sites can block Claude Duet from paying. In that case Sam may need to finish the purchase himself.